**Refusing an issuer registration from Claude**

Sometimes a connector has to turn down the `PUT` in which Claude registers a trusted issuer. In that case the server changes nothing, answers with a `4xx` status, and includes `error` and `error_description`, both of which the administrator sees in Claude. When the approving user isn't an administrator of the workspace, the right error is `access_denied`. When a different customer's workspace holds that issuer, it is `issuer_in_use`. These rules belong to express admin setup in Enterprise Managed Auth, offered on Claude Team and Enterprise plans.